**The three skills of MCP Server Dev**

The MCP Server Dev plugin in the Claude plugin marketplace provides three composable skills: `build-mcp-server`, `build-mcp-app` and `build-mcpb`. Together they walk a developer through the whole process of creating an MCP (Model Context Protocol) server for Claude. That process begins with choosing a deployment model and a tool design pattern, then continues through scaffolding code, adding authentication, and packaging the server for distribution.